A self-hosted Claude Code runner may sit on a host where login is forced, either through `forceLoginOrgUUID` or through `forceLoginMethod` set to `"claudeai"` in managed settings. To let the `claude -p` commands in that runner's sessions use `--nested-model-access` there, an administrator sets `allowNestedModelAccessUnderForceLogin` to `true` (Boolean, unset by default, v2.1.327 or later). The cost is that those two login keys stop being a security boundary, because any program on the machine can pretend to be the runner. For that reason the key belongs only on runner hosts.